Rescue medicine is placed at 6.5.1, beneath 6.5 Concomitant Therapy, and randomization and blinding appear at 6.3 as measures to minimize bias, with 6.4 Study Intervention Compliance between them. Product matters sit in 6.2 Preparation/Handling/Storage/Accountability: acquisition and accountability; formulation, appearance, packaging and labeling; storage and stability; and preparation. The description of the intervention and its dosing and administration belong to 6.1 Study Intervention(s) Administration. These five subsections form Section 6, Study Intervention, in the protocol outline prescribed by the clinical-trial-protocol skill in Anthropic's anthropics/healthcare repository.